`config.py` is the workspace file of the Chief of Staff breakout in Anthropic's agent-sdk-workshop, the exercise where you build an agent that handles an executive's calendar, briefings and drafts. Two things in this Python file are meant to be changed. The first is the component selection, meaning which tools and which sub-agents (helper agents the main agent delegates to) are enabled. The second is the system prompt.